A plant manager wants a single figure each morning that says how well the equipment was used the day before, and she wonders what goes into it when Claude prepares the report. In Anthropic's Claude for Manufacturing plugin, that job falls to the daily-production-report skill, which carries a reference file at `reference/oee.md`. The file opens with an instruction to Claude: "Load this before computing anything." It defines the figure, OEE, as the product of three components:

```
OEE = Availability × Performance × Quality
```

The rest of the file explains how each component is calculated and which traps distort it. The plugin is a reference implementation, provided as is, and Anthropic says it is not actively maintained or monitored.